Rasa Petrovic builds a tutoring app on the Claude API, and her students' sessions run to dozens of exchanges. She wants each request to carry less data, and she wants students to wait less before a reply starts to appear.

Message threads, which Anthropic announced in public beta on November 2, 2026, address both goals. The feature sends only new messages each turn. According to Anthropic, long conversations and agent loops, in which a program calls Claude repeatedly to work through a task, therefore send smaller requests and get a lower time to first token, meaning a shorter wait before the first piece of the response arrives.

Rasa can try the feature by adding the `thread` parameter and the `message-threads-2026-08-12` beta header to her requests. Her first request carries the full conversation, and each later one carries the new messages plus the ID of the previous response.